A developer at a board-game publisher opens the same shell used for trying out the rules-checking client, ready to restart the stack with a new server API key. The stack is self-hosted Claude Managed Agents on Docker Compose, with an extra Compose file and a custom project name. It still uses the sample key, which blocks upgrades from 0.17.0 or earlier.

Prepare the terminal before replacing the key:

```bash
unset ANTHROPIC_BASE_URL ANTHROPIC_API_KEY ANTHROPIC_AUTH_TOKEN
export COMPOSE_FILE=docker-compose.yml:docker-compose.egress.yml
export COMPOSE_PROJECT_NAME=rulescheck
```

Without the `unset`, Compose passes those three values to your server, which uses them for model calls. `COMPOSE_FILE` is needed if the stack uses extra Compose files, and it must list every file, including `docker-compose.yml` and any `docker-compose.override.yml`. `COMPOSE_PROJECT_NAME` is needed only for a custom project name, which is `rulescheck` in this example.